The bucket name in the **Connect storage** dialog's command is meant to be run exactly as the Claude Console shows it when you set up customer-owned Amazon S3 storage for Enterprise Frontier Safeguards (in beta). If you changed that name and **Test setup**, the dialog's check of your setup, reports that Anthropic could not assume the verify role, tell your Anthropic account team.